A support team lead named Marcus remembers that his ticket-triage agent was configured differently a few edits ago, and he wants to look at that earlier setup from Terraform. In the Anthropic Terraform provider (public beta), the `anthropic_beta_agent` data source reads a Claude Managed Agents agent and accepts an optional `version` argument, a Number that picks which version of the agent is returned.

```hcl
data "anthropic_beta_agent" "triage_old" {
  agent_id = var.agent_id
  version  = 2
}
```

Without `version`, the data source returns the most recent version, which is why Marcus kept seeing only the current settings. If he does set it, the value must be at least 1, so 0 is not a valid choice.